Printed output alone doesn't cover every certificate authority (CA) in use when you prepare to remove a Claude Enterprise MCP tunnel install. An install may print nothing and still serve a CA, and a CA may remain served after a return to the old one, so note those too. Mid-replacement, both the old value from your records and any newly printed value count. An added Docker Compose host borrows its first host's certificate, so all of that first host's CA fingerprints go on record for it.